**When the server rejects a spend limit change**

A spend limit change made in Claude Code can be turned down by the server, which may explain why. Pick a value that meets the stated reason; a smaller amount is one example. Should repeated attempts still fail, open your claude.ai billing settings in a browser and change the limit there. The rejection appears as `Could not update your spend limit: <reason from the server>`.